A regional sales director wants to see how a sales team at an AI company uses its own tools, shown by people who carry a quota or run a segment. She can only watch late in the evening.

Anthropic has an on-demand webinar that fits, titled "How Anthropic's sales team run their week with Cowork." Two members of Anthropic's sales team present it: Travis Bryant, Head of US Mid-Market GTM (go-to-market), and Brittney Tong, Growth Account Executive. They show some of the Claude Cowork workflows they use every week. Because the session is on demand, the director can watch it when she has time. It covers three workflows: a daily briefing, a Friday forecast, and an overnight account-scoring routine.